`~/.claude/CLAUDE.md` is the broadest of the markdown instruction files that Claude Code reads automatically. Its scope is every project on your machine, so whatever it says applies no matter which repository you open. That makes it a good home for personal preferences, for example "I use pnpm, not npm" or "always suggest tests." Claude Code merges it with the more specific `CLAUDE.md` files it finds in the project.